An AI agent that checks who its user is, runs each tool call past Ory Permissions for authorization, and keeps a structured record of its activity can be built by placing `@ory/argus` directly into the Claude Agent SDK. Ory packages that approach as a Claude Code skill named ory-build-agent, which ships in the Ory Agent Plugin listed in the Claude plugin marketplace.